**Q: Our Entra UPNs are employee numbers. I figured the default SCIM mapping was safe for Claude and only the SSO claim mattered. Wrong?**

Yes, on both counts. In Microsoft Entra ID, `userPrincipalName` is the default SCIM `userName` mapping, and when it's in employee-ID format rather than a real email, you should switch SCIM provisioning to the `mail` attribute. Handling one side alone isn't enough either: the SCIM mapping and the single sign-on (SSO) email claim must both be checked and updated so they match. SCIM is under Enterprise applications → Provisioning. SSO claims are under Single sign-on → Attributes & Claims or App registrations → Token configuration. This concerns Claude Enterprise plans and Console organizations using SCIM.